Smaller tokens allow a language model to handle words that are uncommon or that it has never seen before. Tokens are the model's smallest individual units, and the small ones include subwords, characters, and even bytes in the case of Unicode. Larger tokens have a different benefit: they improve data efficiency during pretraining and during inference, and so they are used when possible. This trade-off is a general one, not something unique to Claude.